At a design studio, Claude Desktop connects to Vertex, and people sign in through OAuth. The studio's IT generalist keeps a help page that tells colleagues which account to use, and she would prefer to supply a hint to the sign-in through configuration.

Claude Desktop v1.12603.0, released on 2026-06-11, added a managed key for it: `inferenceVertexOAuthLoginHint`, a string that holds the Vertex OAuth login hint. That name is the MDM form, deployed through a plist or the registry. For a local configuration file or bootstrap remote configuration, the JSON form is shorter and lives with the other credential settings, at `inference.credential.loginHint`:

```json
{
  "inference": {
    "credential": {
      "loginHint": "<string>"
    }
  }
}
```

The studio's machines need v1.12603.0 or a later version, as that release was the first to include the key.